**Q: My manager asked me to pick test cases for a Claude Fable 5 trial. I was going to reuse our usual regression set of routine tasks. Good enough?**

That set alone will probably give an incomplete picture. Testing Claude Fable 5 only on simpler workloads tends to undersell its capability range. The teams getting the best outcomes point it at their hardest unsolved problems, so add the work your team hasn't cracked yet, such as a stalled project or a bug that has resisted every attempt.

Your routine tasks can stay in the trial, because Claude Fable 5 also performs reliably on straightforward work. They just shouldn't be the only evidence your manager sees.